The debug panel of a recipe-scaling app displays Claude's reasoning above each action. After the developer made the unit-conversion function mandatory, the panel went blank for those calls, and code that treated the first block as reasoning broke.

This is how the Claude API combines forced tool use with adaptive thinking (`thinking: {"type": "adaptive"}`), the mode in which Claude determines when and how much to think. Where a model accepts the combination, a forced tool call skips thinking. The response opens with the tool call and contains no `thinking` block, so blocks should be selected by `type` and not by position.

Acceptance is not universal. Certain models are exceptions, listed in the Claude API's guidance on forcing tool use, so the developer should check the chosen model there. If reasoning before the call matters, `tool_choice: {"type": "auto"}` leaves the call unforced.